**Q: I started a Claude Managed Agents session earlier and saved its ID. How do I look up that one session again?**

Send a GET request to the Get Session endpoint of the Claude API: `GET /v1/sessions/{session_id}`. Put the saved ID in place of `{session_id}`, and the API returns that single Managed Agents session. Session IDs look like `sesn_011CZkZAtmR3yMPDzynEDxu7`, so the full URL on the Claude API would be:

```
https://api.anthropic.com/v1/sessions/sesn_011CZkZAtmR3yMPDzynEDxu7
```

Get Session belongs to the beta part of the Claude API reference, and the documented requests carry the header `anthropic-beta: managed-agents-2026-04-01`. A successful call responds with status 200 and a JSON object describing the session, including fields such as `status`, `agent` and `usage`.